The admin list in a nonprofit's Claude Enterprise settings still shows two entries for the link to its volunteer roster, one of them dead. The developer who handled the swap can't tell whether tokens must be cancelled before clearing the stale entry, or whether the action can be undone.

For a replaced MCP tunnel that was marked "This is a beta tunnel", the cleanup step is archiving, and it comes after the old install has been stopped. The developer asks the Owner to open the tunnel with the old domain and choose **Archive** from its three-dot menu. Archiving is permanent, so the Owner confirms that the domain shown is the old one before clicking. An old beta tunnel has no connect or setup tokens, so nothing needs revoking first. Deleting the old credentials follows.